The "Batch Job + Webhook Pipeline" example is a file in the scribe skill of the partner-built Zoom plugin for Claude. The plugin is in Anthropic's GitHub repository anthropics/knowledge-work-plugins, and the example's path inside it is `skills/scribe/examples/batch-webhook-pipeline.md`. It opens with its guidance on when Zoom Scribe batch mode applies: "Use batch mode when you need to process stored archives asynchronously." The file then gives the job flow, a submit request and a pattern for verifying webhooks.